`client.user_profiles.retrieve()` in the Anthropic Python SDK fetches one Claude API user profile by its ID. Vendors call it to see whether Anthropic approved one of their customers (an end customer) for zero data retention (ZDR). The `programs` attribute of the returned profile holds the approval status. In this example, `profile_id` is the ID of the end customer's user profile:

```python
client = anthropic.Anthropic()

profile = client.user_profiles.retrieve(profile_id)

print(profile.programs)
```